A design-handoff tool lets its Claude Managed Agents read a studio's files through an MCP server that the studio authorized with OAuth. The team learns that a connection has gone stale only when a designer complains, and it wants an earlier warning.

The OAuth credential is kept in a vault, the Managed Agents resource that holds credentials. When an MCP OAuth vault credential fails to refresh, Anthropic sends the webhook `vault_credential.refresh_failed` to every endpoint subscribed to that type. Subscriptions are set in the Console under Manage -> Webhooks. The payload identifies the credential in `data.vault_credential_id`.

In a Flask handler using the Python SDK, with `alert_oncall` as the app's own function:

```python
event = client.beta.webhooks.unwrap(
    request.get_data(as_text=True),
    headers=dict(request.headers),
)
data = event.data
if data.type == "vault_credential.refresh_failed":
    alert_oncall(data.vault_credential_id)
```

Any 2xx response acknowledges the delivery.